Following a merger, a retail analytics firm has one team on AWS, one on Google Cloud, and one on Microsoft's platform. All three want Claude to build reports from the same packaged instructions, and a backup job is supposed to pull each package's files down nightly.

Agent Skills, folders of instructions, scripts, and resources, are stable on the Claude API, Claude Platform on AWS, Claude Models on Google Cloud (Anthropic managed), and Microsoft Foundry. Each team therefore has a route.

Foundry carries two limits. Skills work there only on Hosted on Anthropic deployments, so that team should confirm its deployment type. Foundry also does not support the skill version download endpoint:

```
GET /v1/skills/{skill_id}/versions/{version}/content
```

The backup job cannot use that call on Foundry, so the team should keep its own copy of the Skill files.